The persona for a language-tutoring app lives in three copied config files, and each service has drifted to a slightly different prompt and tool list. The team wants one stored definition of who the tutor is and what it can do. In Claude Managed Agents, that definition is the Agent, a persisted, versioned object at `/v1/agents`. It defines capabilities and persona together: the model, the system prompt, the tools, the MCP servers and the skills. The team creates the tutor with `POST /v1/agents` and keeps its ID. Each lesson then runs as a Session, a stateful interaction that references the agent by that ID. Because the agent is persisted, all three services can point to the same object and drop their own copies of the settings.